A wine shop asks Claude for one "field: value" line per attribute of a tasting sheet, with citations enabled in the Claude API. The parser treats each response block as one line, so `region: ` and its value land in different records.

Blocks and lines do not match one to one. A `text` block with `citations` (pointers to supporting passages) may hold just a value or an entire line. Rebuild the lines by walking the `text` blocks in order, appending their text, and opening a new line at every newline character. Give a block's citations to each line that includes some of its text. This Python treats `content` as the response's block list in dictionary form:

```python
lines = [{"text": "", "citations": []}]
for block in content:
    if block["type"] != "text":
        continue
    for i, part in enumerate(block["text"].split("\n")):
        if i > 0:
            lines.append({"text": "", "citations": []})
        if part:
            lines[-1]["text"] += part
            lines[-1]["citations"] += block.get("citations") or []
```